**Seventy percent less per request from one compaction setting**

A 70% drop in cost per request came from changing a single number in an Anthropic internal test. The model was Claude Haiku 5.5, each turn added 10,000 tokens, and the conversation used compaction at a token threshold. Moving that feature's `trigger` from the default of 150,000 down to 90,000 produced the saving. On the Messages API, Claude Haiku 5.5 bills a request at 5 times the price once its prompt passes 100,000 tokens. Treat the result as directional, and measure it against your own turn sizes.